**Where a plugin's new tools and server processes come from**

If Claude gains new tools after you enable a Claude Code plugin, they can come from the MCP servers that the plugin declares, which Claude Code connects to. Enabling the plugin can also launch local processes: Claude Code starts a process on your computer for an MCP server of the stdio type, and it starts any language (LSP) servers the plugin lists. Neither the MCP servers nor the LSP servers are placed inside the sandbox.